# Questions and answers on the tools behind the clinical-trial-protocol-skill

**What must be installed for trial research?** The clinical-trial-protocol-skill in the anthropics/healthcare GitHub repository lists the clinical trials MCP server as a required prerequisite. The server gives Claude two tools for trial data. It can be added by dropping its `.mcpb` file into Claude Desktop or through manual configuration in Claude Desktop settings.

**How is the connection verified?** Step 1 of the skill, which researches similar protocols, runs an automatic test of MCP connectivity at startup.

**Which fields does `search_clinical_trials` accept?** It searches by `condition` (for example "pancreatic cancer"), `intervention` (for example "CAR-T"), `sponsor` (for example "NIH") and `location` (for example "Boston"). The `status` field takes "recruiting", "active", "completed" or "all", with "recruiting" as the default. The `phase` field takes "1", "2", "3", "4" or "early_phase1".

**How many results can one search return?** The default for `max_results` is 25, and the limit is 100.

**Where do a trial's eligibility criteria come from?** They come from `get_trial_details`, which looks up one specific trial by its identifier, `nct_id`, such as "NCT04267848". The comprehensive details it returns also include outcomes, study design and contact information.

**Does the skill include a statistical tool of its own?** Yes, it includes the utility script `scripts/sample_size_calculator.py` for statistical power analysis, and the skill describes this script as validated. The skill's README cautions that generated protocols do not substitute for professional biostatistician review.